**Refreshing a plugin that an administrator put there**

An IT engineer at a logistics firm maintains a shell script that keeps the Claude Code plugins on staff machines current. Some of those plugins were installed by administrators, and he wonders whether his script can both add new ones at that level and bring the existing ones up to date.

Only the second job is possible from the `claude plugin` commands. Claude Code plugin commands write to a scope chosen with `--scope`, normally `user`, `project`, or `local`. The fourth value, `managed`, is special: it is the single scope that can be updated but cannot be installed to. His script can therefore run this:

```bash
claude plugin update formatter@my-marketplace --scope managed
```

The new version loads in the next session, or after `/reload-plugins` in a running one. He drops the idea of installing with `--scope managed`, since installation does not target that scope.